Claude Models on Google Cloud (Google managed) is one of the platforms through which Claude models can be used. It offers three kinds of endpoint: global, multi-region and regional. The platform also sets its own model lifecycle dates, so a developer running a model such as Claude Sonnet 5.6 there should go by this platform's dates for how long the model remains available.